"Will this schedule ever be needed again?" If the answer is yes or maybe, a recurring agent in Claude Managed Agents (beta) should be paused, because a pause can be undone. If the answer is a firm no, as with a project that has ended, there is an operation that halts the cron schedule and leaves the scheduled deployment immutable. It is terminal, so it offers no way back. That operation is ArchiveDeployment, sent as `POST /v1/deployments/{deployment_id}/archive`.